# Decision guide: disable or revoke an API key in the Claude API

The beta organization API of the Claude API offers two ways to turn an API key off. They differ in whether the key can come back. In each path below, `{api_key_id}` is the ID of the key concerned.

**If the key may be needed again, disable it.** Disable API Key switches the key off, and it stays off until it is enabled again.

```
POST /v1/organizations/api_keys/{api_key_id}/disable
```

**If a disabled key should return to use, enable it.** Enable API Key is the counterpart of Disable and turns a disabled key back on.

```
POST /v1/organizations/api_keys/{api_key_id}/enable
```

**If the key should never work again, revoke it.** Revoke API Key turns the key off for good. Anthropic's documentation warns: "This can't be undone."

```
POST /v1/organizations/api_keys/{api_key_id}/revoke
```

An administrator who is unsure whether a key is still wanted keeps the choice open by disabling it, since only that action can be reversed.

**If the goal is to view or create your own keys, use the Claude Console.** The API keys page there is the place for that task. By contrast, the Admin API's Retrieve API Key endpoint is intended for programmatic key management.

Enable, Disable and Revoke are three of the six endpoints under `/v1/organizations/api_keys`. List API Keys, Retrieve API Key and Update API Key make up the other half.